# Messages in the Anthropic Go SDK

The Anthropic Go SDK (anthropic-sdk-go) groups message operations under `client.Messages`, where `client` is the SDK's API client. Each method takes a `context.Context` first and maps to one HTTP endpoint of the Claude API.

**Creating a message.** `client.Messages.New(ctx context.Context, params anthropic.MessageNewParams)` sends POST /v1/messages. Its return value is the pair `(*anthropic.Message, error)`.

**Counting tokens.** Token counting has its own method, endpoint and types. `client.Messages.CountTokens(ctx context.Context, params anthropic.MessageCountTokensParams)` sends POST /v1/messages/count_tokens and returns `(*anthropic.MessageTokensCount, error)`. The parameter type is `anthropic.MessageCountTokensParams`, not the `anthropic.MessageNewParams` that `New` takes.

**Message batches.** Batch operations sit one level deeper, under `client.Messages.Batches`. A batch is created by `client.Messages.Batches.New`, which takes `params anthropic.MessageBatchNewParams` and sends POST /v1/messages/batches. It is retrieved by `client.Messages.Batches.Get`, which takes `messageBatchID string` and `query anthropic.MessageBatchGetParams` and sends GET /v1/messages/batches/{message_batch_id}. Both calls return `(*anthropic.MessageBatch, error)`.

The four calls are shown below as independent examples. The variables hold parameter values of the types named in the comments.

```go
// newParams: anthropic.MessageNewParams
msg, err := client.Messages.New(ctx, newParams)

// countParams: anthropic.MessageCountTokensParams
count, err := client.Messages.CountTokens(ctx, countParams)

// batchParams: anthropic.MessageBatchNewParams
created, err := client.Messages.Batches.New(ctx, batchParams)

// getQuery: anthropic.MessageBatchGetParams
fetched, err := client.Messages.Batches.Get(ctx, messageBatchID, getQuery)
```

Two methods here are named `New`, and they differ in what they return: `client.Messages.New` yields an `*anthropic.Message`, whereas `client.Messages.Batches.New` yields an `*anthropic.MessageBatch`.